Full branding control and an interface built entirely by the developer come with a trade: the product gets core video features and video sessions, which is the Zoom Video SDK's profile. Full Zoom features and actual Zoom meetings, shown in either the default Zoom UI or a custom one but with limited branding customization, describe the Zoom Meeting SDK. This side-by-side comparison appears in `build-zoom-video-sdk-app`, a skill in the partner-built Zoom plugin of Anthropic's knowledge-work-plugins repository.